**Putting one agent in charge of several specialists**

To have one agent direct a team, create the specialists first, keep their IDs, and then create the lead agent with those IDs as its roster. In the Claude Managed Agents beta, the lead is called the coordinator, and the setting that makes it one is the `multiagent` field with `"type": "coordinator"`. The call also carries the beta value `managed-agents-2026-04-01`. This Python SDK snippet builds one specialist, a pricing agent, and places it under a proposal writer together with an advisor model.

```python
BETAS = ["managed-agents-2026-04-01"]

pricer = client.beta.agents.create(
    name="pricing_modeler",
    description="Builds pricing options from seat count and usage.",
    model="claude-opus-5",
    system="Pricing rules are in /mnt/user-data/pricing_rules.md.",
    tools=[{"type": "agent_toolset_20260401"}],
    betas=BETAS,
)

coordinator = client.beta.agents.create(
    name="Proposal Writer",
    model="claude-opus-5",
    system="Send the seat count and usage tier to pricing_modeler.",
    tools=[{"type": "agent_toolset_20260401"}],
    multiagent={
        "type": "coordinator",
        "agents": [pricer.id, {"type": "advisor", "model": "claude-opus-5"}],
    },
    betas=BETAS,
)
```